A chess-coaching app shows Claude's commentary word by word as it arrives. Its developer recorded a few real streams, listed every kind of message in them, and made the client crash on anything else. His reasoning was that the app always sends the same version date, so the list can never grow.

The Claude API makes no such promise. Streaming event types are an enum-like output value, a value taken from a set of options, and Anthropic may add new variants to such values within a given API version. A new event type can therefore arrive while the app's `anthropic-version` header stays exactly the same.

Generally, Anthropic will not break usage that follows the documented API reference. A closed list built from recordings is the app's own assumption, so the developer replaces the crash with a branch that logs the unfamiliar event type and keeps reading.